An interval computed over eval tasks has a lower end, and one example way to judge a faster Claude API setup is to require that lower end to reach or exceed a required quality level. The level is a number recorded before comparisons begin, taken from the user's choice or from the default. It filters which changes stay, and it has no say over which ones get tried. In a measured latency search of many speed changes, this level is the quality bar.